**Two services, same plugin version, differently spelled error reasons**

*One of our services logs `scan_invalid_archive` and another logs `scan-invalid-archive` from the Claude Plugins API. Are these separate errors?*

They are one error. A Plugins API request that sends the `ce-plugins-2026-09-01` beta receives the `reason` values of an `errored` content scan with hyphens where the underscores would be, so check whether your second service sends that beta.

| Underscore form | With `ce-plugins-2026-09-01` |
| --- | --- |
| `scan_invalid_archive` | `scan-invalid-archive` |
| `scan_did_not_finish` | `scan-did-not-finish` |
| `scan_unavailable` | `scan-unavailable` |

The meaning and the remedy are the same in both spellings. Code shared between the two services has to match the form that each request gets back.